When an eval report from the claude-api skill looks wrong, the repair happens upstream of the HTML. `report.html` is the product of a Node report builder, so the sequence is to correct the underlying data and then rebuild, which yields a fresh report to check. For faults such as dashes instead of scores or unreadable metric ids, the places to edit are the runner's `grade` output and `_state.json`.